**There's a `networking` setting on the environment and another on the vault credential in Claude Managed Agents. How do they relate, and can I put a wildcard on the credential?**

They are separate gates. The credential's list says which hosts may receive the real secret, and it opens nothing by itself. The environment must also allow the host; in a `limited` environment, that means `allowed_hosts` has to cover it. Skip the wildcard. In Managed Agents (beta), responses come back to the sandbox unredacted, so a host that returns your key hands it to the agent's code. Set the credential to `limited` with exact hosts, and leave out wildcards, shared-hosting domains, and any host that echoes request headers.